Key deletion under Claude's customer-managed encryption keys (CMEK) covers three actions in your key management service (KMS): deleting the key, scheduling it for deletion, and destroying its key material. Each has the same consequence, which is that Anthropic can't recover the data the key protects. Anthropic has no way to undo the action because it keeps no copy of your key.